**Quickest curl command to list my Claude Message Batches?**

Call the List Message Batches endpoint (`GET /v1/messages/batches`) on the Claude API host, `api.anthropic.com`, with your API key in the `ANTHROPIC_API_KEY` environment variable:

```bash
curl https://api.anthropic.com/v1/messages/batches \
    -H 'anthropic-version: 2026-10-21' \
    -H "Authorization: Bearer $ANTHROPIC_API_KEY"
```

The key goes in the `Authorization` header as a bearer token, and `anthropic-version` is set to `2026-10-21`. With no query parameters, the call returns up to 20 batches from the Workspace, most recently created first. Claude Platform on AWS and Google Cloud (Anthropic managed) use different URLs and authentication for the same listing.